**After upgrading Claude Code, my mod's exact-tree assertions fail in `claude plugin test`, and one slow call now fails too. I didn't change my code. What happened?**

Claude Code 2.1.299 (October 14, 2026) made two changes to `claude plugin test` that match those symptoms.

The first concerns `ui.render` trees. Each mod's Box or Text root now carries an extra piece naming the mod:

```
part: { plugin }
```

An assertion that compares the exact tree must include it.

The second is a time limit. A call to a `$` method served by a mod fails if it has not answered within ten seconds. A session applies that same limit, so the test now behaves as a session does.